One column is still empty in the cost spreadsheet for a ski conditions app: "fee per resort page opened." The developer cannot find a number to put there, and also wants a count of pages opened per question.

On the Claude API, the web fetch tool has no additional charge, so that column can be deleted. Fetched content that becomes part of the conversation context is billed at standard token rates, and that is the whole cost of fetching. The count appears in each Messages API response under `usage.server_tool_use.web_fetch_requests`:

```json
{
  "usage": {
    "input_tokens": 25039,
    "output_tokens": 931,
    "cache_read_input_tokens": 0,
    "cache_creation_input_tokens": 0,
    "server_tool_use": {
      "web_fetch_requests": 1
    }
  }
}
```

This response made one fetch and used 25,039 input tokens and 931 output tokens.